An accountancy practice's developer adds a rule meant to review the wording of Claude's final answers in Cowork. The rule never triggers, although the rest of his screening service works.

Inference hooks, the Claude Enterprise feature feeding his AI security server, do not inspect Claude's response to the application today. Take a Cowork request in which Claude uses an O365 MCP connector to look up meetings. Three points are hooked: the prompt coming in, the tool call going out to the connector, and the tool result coming back. The middle one is checked only when **Validate tool calls** is on, and one verdict covers every tool call in that response. At each hooked point the flow holds until the server returns allow or deny.

The finished schedule that Claude sends back to Cowork passes unhooked, so his rules belong on those three earlier points.